**`tools`: offering functions in a Claude Messages API request**

`tools` travels in the same Messages API request as the user message and lists the tools Claude may call. Whether a call happens is determined by Claude, from the user's request and the tool's description. A Python SDK example:

```python
tools = [{
    "name": "create_calendar_event",
    "description": "Create a calendar event with attendees and optional recurrence.",
    "input_schema": {
        "type": "object",
        "properties": {"title": {"type": "string"}},
        "required": ["title"],
    },
}]

response = client.messages.create(
    model="claude-opus-5-6",
    max_tokens=1024,
    tools=tools,
    messages=[{"role": "user", "content": "Create an event titled Sync."}],
)
```